Must a copied client be told its key, base URL and extra headers again? In the Anthropic C# SDK v13 (Claude API version `2026-10-21`), it does not, as long as the modifier that makes the copy leaves credentials alone. The copy goes on using the source client's credential along with its `BaseUrl` and `ExtraHeaders`. A modifier that builds fresh `ClientOptions` from scratch gets the same carry-over. The method that copies a client this way is `WithOptions`.